`/invite @Claude` is the Slack command that adds Claude Tag, which is Claude working in a team's Slack channels, to the channel where the command is run. It covers two situations beyond the channel list on the launch step of setup, which offers public channels: adding Claude to a private channel, and adding Claude to more channels later.

```text
/invite @Claude
```